Three separate questions come up when administering Claude Tag in Slack, and each has its own setting. Which people may invoke it? The Claude Tag page's `Who can tag Claude` row answers that. In which workspaces and channels does it respond? That depends on each scope (Slack as a whole, a workspace or a channel), through its enable switch, its `Claude Tag version` and `How should Claude work in channels with guests`. Which credentials and repositories can it use? Neither of the first two settings governs credentials; that job belongs to the access bundles bound to scopes.